**`New`, `Get`, `StreamEvents` and `McpOauthValidate` in the Go SDK**

`New`, `Get`, `StreamEvents` and `McpOauthValidate` are Go SDK method names for Claude Managed Agents (beta), found under `client.Beta.*`. Each corresponds to a differently named method in Python and TypeScript: `New` to `create`, `Get` to `retrieve`, `StreamEvents` to `stream`, and `McpOauthValidate` to `mcp_oauth_validate`. The streaming method is not called `Stream`.

```go
client.Beta.Sessions.New                        // create a session
client.Beta.Agents.Get                          // fetch an agent
client.Beta.Sessions.Events.StreamEvents        // stream session events
client.Beta.Vaults.Credentials.McpOauthValidate // mcp_oauth_validate
```